A kiosk manufacturer's security team, verified for Claude Mythos access, has an agent that operates a device's admin panel with mouse and keyboard to check its settings. After the move to Claude Mythos 5.2, the copy on Amazon Bedrock keeps running while the copy on the Claude API fails with a 400 error.

Both copies declare computer use with a `tools` entry of type `computer_20251124`. On Claude Mythos 5.2, that earlier tool works only on Amazon Bedrock and returns a 400 error on every other platform.

For the failing copy, the team declares `computer_toolset_20260801`, the toolset through which Claude Mythos 5.2 supports computer use. Changing the type string isn't the whole job: the agent loop, the code that carries out the model's actions, also has to be updated for the toolset.